**The Files API upload response has no field named `file_id`. What do I send to Claude, then?**

Send the response's `id`. The upload returns the identifier under `id`, and a Claude Messages request takes that same value under the name `file_id`. This Python example uploads a PDF and asks `claude-opus-5-6` for a summary through a `document` block:

```python
import anthropic

client = anthropic.Anthropic()

uploaded = client.files.upload(
    file=("document.pdf", open("/path/to/document.pdf", "rb"), "application/pdf"),
)
file_id = uploaded.id

response = client.messages.create(
    model="claude-opus-5-6",
    max_tokens=1024,
    messages=[
        {
            "role": "user",
            "content": [
                {"type": "text", "text": "Please summarize this document for me."},
                {"type": "document", "source": {"type": "file", "file_id": file_id}},
            ],
        }
    ],
)
print(response)
```

Keep these IDs on your server. Uploaded files are accessible to the whole workspace, so never accept a `file_id` from an end user or another untrusted party.